# Questions and answers: data handling and access for Claude thinking titles

*What is being discussed?* When a streamed Messages API request sets `thinking.display` to `"titles"`, Claude sends short status lines, called thinking titles, that describe its work during reasoning. The feature is in beta.

*Are titles eligible for zero data retention?* Yes. They have ZDR eligibility, although Covered Models are subject to restrictions. The endpoint this applies to is `/v1/messages` with `display: "titles"`.

*Does ZDR eligibility mean HIPAA eligibility as well?* No, the two statuses differ for this feature. Titles are not eligible under HIPAA readiness.

*What happens if a HIPAA-enabled organization tries them?* The API answers with a 400 error. The trigger is the header: any request from such an organization that sends `thinking-display-titles-2026-12-01` fails. The remedy is to leave the header off and pick a display value other than `"titles"`.

*What does that header do in general?* It belongs to the family of beta headers, which open up experimental features and new model capabilities before those are folded into the standard Claude API. For titles it is required, and `"titles"` without it returns a 400 error.

*Could a Managed Agents session show titles if the header were added?* No. Titles depend on a display setting inside the `thinking` field, and agents don't have that field. Only the Messages API supports titles. Session events are the way to follow an agent's progress.

*Do titles lower the cost of thinking?* They don't. The full thinking tokens are still billed.